Three structures are offered when Claude asks how a company intends to bring on a worker: direct contractor, staffing agency temp, and vendor/SOW, the company-to-company option. Choosing the staffing agency route brings two follow-ups, namely who pays the worker and who controls the day-to-day work. Further questions concern a written contract, the rough length of the engagement (weeks, months, over a year), and whether the person will work beside employees doing similar work. This set of intake questions comes from the worker-classification skill in the employment-legal plugin of Anthropic's claude-for-legal repository.